# Troubleshooting: unexpected values in a Create User Profile response

These entries cover the object that the Claude API returns from `POST /v1/user_profiles`, the beta endpoint that registers a platform's end customer as a user profile.

**The profile says `application`, but the customer is a company we resell to.**
The request left out `access_type`. With the field omitted, the response shows `"access_type": "application"`, the default, which describes an individual end-user of the platform's product. Sending `"entity_type": "business"` does not change this: Anthropic's own example sends that value and gets `application` back. A resale customer is identified with `passthrough`.

**`email_hash` and `name_hash` appear although we never sent them.**
Every field of `external_user_details` is present in the response, and any field the platform has not supplied is `null`. Code should test for a `null` value, because testing whether the key exists proves nothing.

**`cyber.status` is `active`, yet no tier is.**
The `programs` object reports standing in Anthropic programs, and the documented example shows this very combination for the Cyber Verification Program:

```json
"programs": {
  "cyber": {
    "requirements": null,
    "status": "active",
    "tiers": {
      "a": {"status": "inactive"},
      "b": {"status": "inactive"},
      "c": {"status": "inactive"}
    }
  },
  "efs": null
}
```

The status also reads `active` when a profile has the program's access to earlier models, which is not a tier. Read the tier you need directly.

**`programs` is missing.**
Look at the `anthropic-beta` header. Under `user-profiles-2026-09-04` and earlier beta headers, `trust_grants` is served in its place. The documented curl examples for the direct Claude API, Claude Platform on AWS and Google Cloud (Anthropic managed) all send `anthropic-version: 2026-10-21` with no `anthropic-beta` header.